Tool calls need extra care once a Claude turn is split over several responses, because calls can appear in earlier responses as well as the last one. If a response stops with `tool_use` and offers no `available` resumption token, its `content` is added to the turn's `assistant` message, and the rules for client tools then apply. Tools are one of several areas with dedicated handling. The others are the SDK, message threads and the Message Batches API. All of these special rules are part of Resumable Messages, a Claude API feature in beta under the header `resumption-2026-10-08`.